**Q: I'm using the Zoom plugin for Claude to build a Whiteboard integration. I figured I'd copy the paths out of the examples folder and use one set of whiteboard scopes for every call. Is that how it's meant to work?**

No on both counts. The Zoom plugin's Whiteboard reference, `skills/rest-api/references/whiteboard.md` in Anthropic's knowledge-work-plugins repository, notes that Zoom Whiteboard API scope names are defined per operation and frequently use granular names. It says to check the Zoom API Hub operation page for the exact scopes before implementation.

For paths, use the Whiteboard reference itself, which is intended for endpoint discovery and inventory. The rest-api skill's `../examples/` folder is there for orchestration patterns, and the reference states that it is not the canonical place to take path names from.